**Moving Claude Science code out of Anthropic's cloud**

An Owner on a Team or Enterprise plan who wants Claude Science's tools to run code only on members' computers or connected servers switches off the Claude Science **Cloud** setting. That doesn't stop every cloud command, since a separate control, **Cloud code execution and file creation** under **Organization settings > Capabilities**, governs those. Switching the separate control off breaks things, as Claude Science depends on it for analyses and skills in chats. For organizations that keep **Cloud** in use, **Chat and Cowork unified** must be on as well.